After a week spent mapping risks for a new independent project, a postdoc asks a colleague whether any of it will matter half a year from now, once experiments start failing. The scientific-problem-selection skill in Anthropic's bio-research plugin, a framework for choosing research problems, addresses that horizon directly with three expected 6-month outcomes. Decisions should come faster, because the scientist has a framework to apply. Adversity should be handled productively. There should be no existential crises, because the risks have been mitigated. Two of the nine component skills match these aims: Skill 2, Risk Assessment, produces a Risk Assessment Matrix, and Skill 6, Adversity Response, produces an Adversity Playbook that prepares for crises as opportunities. These are outcomes the skill says it expects at six months.